Claude can be told to analyze marketing campaign data and create Excel dashboards and Word documents from it. The prompt should state explicitly that actionable recommendations for next quarter are needed, not just historical summaries. It should also ask Claude to identify patterns and opportunities in the data: what's working, what's not, and where to reallocate resources. One line that sets this direction is "I need to know what to do differently next quarter."